**Where do tool permissions appear when I list Claude managed agents?**

Look inside the agent's `tools` array. The example response of List Agents (`GET /v1/agents`), part of the Claude API's Managed Agents beta, contains one toolset entry there:

```json
"tools": [
  {
    "configs": [],
    "default_config": {
      "enabled": true,
      "permission_policy": {
        "type": "always_ask"
      }
    },
    "type": "agent_toolset_20260401"
  }
]
```

The entry's `type` is `agent_toolset_20260401`. It holds a `configs` array, which is empty in this example, and a `default_config` object. Permissions sit in `default_config.permission_policy`, an object whose `type` here is `always_ask`, next to the `enabled` boolean.